**`forceLoginOrgUUID` from parent settings**

`forceLoginOrgUUID` passes Claude Code's filter on parent settings, the settings a launching app supplies, even with all five `allowManaged*Only` locks enabled. Claude Code honors the parent's value whenever the managed settings it applies lack an org UUID. If those managed settings do set one, the parent's value is blocked and the managed UUID is what gets enforced. Sign-in through a Claude apps gateway doesn't check this key.